**Pointing at one specific version of a skill**

To pin a reference to a particular Skill Version on the Claude API, or to address that version in a path, a developer needs the version's own unique identifier. Create Skill Version (`POST /v1/skills/{skill_id}/versions`) supplies this value in its response when the version is made. It is found in the returned `SkillVersion` object, in the string field named `id`.